Hundreds of podcast transcripts need simple tagging, and the developer of a podcast discovery app would like `claude-haiku-5-5` on that step while the lead agent stays on `claude-opus-5-6`.

In Claude Managed Agents (beta), a workflow run is a background program that runs many agents. It can use inline agents, which the workflow defines, predefined agents listed in `workflows.predefined_agents`, or both. With nothing listed, the workflow defines every agent. Inline agents take the model of the agent that the session runs, so a different model requires creating an agent and listing it. In Python:

```python
tagger = client.beta.agents.create(
    name="tagger",
    model="claude-haiku-5-5",
    tools=[{"type": "agent_toolset_20260401"}],
)

lead_agent = client.beta.agents.create(
    name="lead",
    model="claude-opus-5-6",
    tools=[{"type": "agent_toolset_20260401"}],
    multiagent={
        "type": "multiagent_20261001",
        "workflows": {
            "type": "enabled",
            "predefined_agents": [{"type": "agent", "id": tagger.id}],
        },
    },
)
```

A run can now use the tagger, and any inline agents run on `claude-opus-5-6`. Amazon Bedrock doesn't offer the `multiagent_20261001` type.